**Briefing: Klaviyo plugin for Claude, with its profile and metric tools**

*What it is.* Klaviyo is a plugin in the Claude marketplace, presented under the line "Report, strategize & create with real-time Klaviyo data". Its listing describes chatting directly with Klaviyo as a way to report, strategize and launch faster.

*What users can ask for.* The listing invites requests for performance summaries, for content and copy, for optimization opportunities and for profile insights. It states that the AI responds with the full context of the user's Klaviyo data.

*Profile tools.* A tool is a named operation that the plugin provides, and six of them deal with profiles. They fall into three pairs:

- `get_profiles` and `get_profile` share the `get_` prefix.
- `create_profile` and `update_profile` are named for creating and updating a profile.
- `subscribe_profile_to_marketing` and `unsubscribe_profile_from_marketing` are named for adding a profile to marketing and removing it.

*Event and metric tools.* Four tools make up this group. Events have one, `get_events`. Metrics have three, which are `get_metrics`, `get_metric` and `query_metric_aggregates`. The last of these is the only tool in the plugin whose name starts with `query_`.